**Briefing: Access and Scope of the Cloverleaf Integration for Claude**

*What it is.* The Cloverleaf integration connects a user's Cloverleaf account to Claude so that assessment-based personality insights about colleagues are available in conversation.

*What a user needs.* The integration requires a Cloverleaf account with completed assessments. Users connect by a secure browser sign-in (OAuth), which leaves them with no API keys to manage.

*What a user can reach.* A connected user can search their organization and open any colleague's personality and coaching profile. The word "any" has a boundary: the people and insights that appear are limited to those the user is already allowed to see in Cloverleaf.

*How permissions work.* The Cloverleaf listing calls everything in the integration "permission-scoped." By that it means that Claude surfaces only the people and insights to which the user already has access in Cloverleaf itself. A colleague whose information is closed to the user in Cloverleaf is therefore not surfaced through the integration either.

*What is kept.* According to the same listing, no conversation content is stored.

*What tools it exposes.* The integration provides six tools, with these exact names:

- `fetch`
- `fetchUserPersonalityDynamicsPairs`
- `renderCoachingFocus`
- `renderRelationshipDynamics`
- `search`
- `startCoachingPlan`

The statements on permission scoping and on storage of conversation content both come from the Cloverleaf listing in the Claude marketplace.